**We survey staff every quarter, and I figured I'd have to start from scratch in Claude Cowork each time, re-explaining how we anonymize. Is that really how it works?**

It doesn't have to be. If you run engagement surveys each quarter, create a project in Claude Cowork from the parent engagement folder, not from a single quarter's folder such as `engagement-Q2`. Building the project at the parent level keeps prior cycles and your anonymization rules attached. A single working folder holds one cycle's survey export, org roster, and previous brief, while the project on the parent folder carries that history and those rules across quarters.